**How should I format file contents for the Claude memory tool's `view` command? Raw text, or numbered somehow?**

Numbered lines are the recommended format. Begin with the header `Here's the content of {path} with line numbers:` and follow it with each line of the file, prefixed by its number.

Counting starts at 1. Each number fills a field 6 characters wide, aligned to the right and padded with spaces, and a tab separates it from the line's content. For a two-line file:

```text
Here's the content of /memories/notes.txt with line numbers:
     1	Hello World
     2	This is line two
```

A single-digit number therefore has five leading spaces, while line 100 has three. Return this text to Claude in the `tool_result` block.